**My gateway code looks up the caller's permissions from `actor_sub` and falls back to "allow" when the claim is empty. Is that fallback reasonable for self-hosted Claude Managed Agents tokens?**

Reverse it. `actor_sub` names the caller that created the session, and it can appear in a tool call's agent token when you use single sign-on. If a rule depends on the caller, refuse any tool call whose token has no `actor_sub`.

The claim can be missing in ordinary operation. Examples are the token of a tool listing, the token of a subagent's call, and every token of a session that the server API key created. With your fallback, a subagent's call or an API-key session would bypass the caller rule.